**Why an easy question may or may not get reasoning**

Send a one-line factual question to two different Claude models and one may reply straight away while the other thinks first. How often a model skips reasoning on easy input varies by model; at `high` effort or higher, Claude Fable 5.2 and Claude Mythos 5.2 reason ahead of nearly every response. Harder questions and higher effort levels both increase the amount of reasoning. All of this describes adaptive thinking, available on Claude 4.6 and later models and Claude Mythos Preview.